A podcast-ad copywriting tool archived the record for an agency that went quiet. The agency is back, wants its own Claude organization to pay, and the developer hopes to pick up with the old record.

The record is a user profile: an entry in the developer's Claude organization that stands for one customer. Linked billing (beta) can link a profile that already exists, with one exception, which is an archived profile. So this old one can't be linked, and the agency needs a profile that isn't archived. A new one can be created with the Python SDK:

```python
client = anthropic.Anthropic()

profile = client.user_profiles.create(
    name="Example Customer Inc.",
    external_user_details={"reference_id": "cust_2abc3def"},
)
```

The tool's other agencies can link their existing, unarchived profiles, whose IDs and usage history stay unchanged.